**Pinned to an older `@anthropic-ai/sdk`: can I still stream tool input?**

*Our lockfile has the Claude TypeScript SDK below 0.136.0. A colleague says eager tool streaming is impossible until we upgrade. True?*

Your colleague is mistaken; only the placement differs. `eager_input_streaming: true` makes the Claude API stream tool input as it is generated. Before 0.136.0, it must be spread onto the tool that the beta `betaZodTool` helper returns:

```typescript
import { betaZodTool } from "@anthropic-ai/sdk/helpers/beta/zod";
import { z } from "zod";

const getWeather = {
  ...betaZodTool({
    name: "get_weather",
    description: "Get current weather for a location",
    inputSchema: z.object({ location: z.string() }),
    run: async ({ location }) => `72°F and sunny in ${location}`,
  }),
  eager_input_streaming: true,
};
```

Once you reach 0.136.0 or later, move the flag inside the `betaZodTool({...})` options, next to `name`, `description`, `inputSchema` and `run`.